A `clid_...` client ID is what `.appAttest(clientID:)` expects in the beta Swift package Claude for Foundation Models. Obtaining one takes the admin role in a Claude Console organization plus an Apple Developer Team ID. The admin visits `platform.claude.com/keys/app-integrations`, enters a name, selects the workspace that pays for usage, and supplies the Team ID with as many as 32 bundle IDs. The result is an app integration, whose **Overview** tab displays the client ID. The Xcode app target also needs the **App Attest** capability, found under **Signing & Capabilities**.